At a drone-photography agency using Claude Platform on AWS to caption aerial shots, a developer's role is allowed to list organization activity. He assumes that the same permission lets him enable the feed in the first place.

Enabling and reading are governed by two IAM actions. Reading the Activity Feed takes `aws-external-anthropic:ListComplianceActivities`. Turning on the Compliance API, which must be on before the feed's Access Transparency events can be read, takes another:

```
aws-external-anthropic:UpdateComplianceSettings
```

The IAM principal needs that action on `Resource: "*"`. The `AnthropicFullAccess` policy includes it, so a principal with that policy needs no separate grant for this action. With the permission in place, he uses the **Compliance API** toggle on the Compliance page in the Claude Console (platform.claude.com/data-controls/compliance).